To replace Zoom's gallery view with a custom layout, a Zoom App enters immersive mode by calling `await zoomSdk.runRenderingContext({ view: 'immersive' })`, and it leaves that mode with `await zoomSdk.closeRenderingContext()`. Both methods belong to the Layers API, the part of the Zoom Apps SDK that, per the Zoom plugin's zoom-apps-sdk skill, is used for immersive video layouts and for camera overlays.